# Worked Example: Scope and Approvals for an MCP Transport Working Group

SEP-2149, the Model Context Protocol's Final process proposal on group governance created 2025-01-15, uses a Transport Working Group as its sample mission statement: a group evolving MCP's transport mechanisms. This illustration carries that group through the Scope part of a charter and then applies the SEP's example authority table. The SEP records the design as accepted and does not reflect later changes, and a real Working Group (WG) documents its own authority levels.

**Setting the boundary.** The authors start with In Scope, an enumerated list of responsibilities. For a WG that list covers specification work (which spec sections or SEPs it owns), reference implementations including SDK components, cross-cutting concerns that call for coordination with other groups, and documentation. Next comes Out of Scope, where they state plainly what falls outside the group's purview so that its mission does not creep. Under Related Groups they name each WG or Interest Group with intersecting work and say how the work overlaps.

**Four situations afterwards.**

- Members debate a transport design question that lies inside the listed scope. WG consensus decides it.
- The design leads to an additive spec change. After WG consensus, Core Maintainer approval is needed.
- A later proposal would be a breaking or fundamental spec change. It needs WG consensus, then Core Maintainer approval together with wider review.
- The group wants to adopt a topic that it listed as Out of Scope. That is scope expansion, which requires Core Maintainer approval.

Admitting people follows a different row of the table: approval of a new WG Member is handled by WG Member sponsors.